A token that a tool returns in its output becomes part of the agent's session content on a self-hosted Claude Managed Agents server. When that session is reviewed for risky behavior, the token travels to your inference provider with the rest of the session. The cause is the way risk detection works: a check sends the content of each session that it reviews, credentials in tool results included.